**Two Claude models share one conversation, and I want the second to follow a different style guide. Editing `system` breaks preserved thinking, so what's the alternative?**

Append a `role: "system"` message carrying the second model's instructions, and state in it that they replace the previous model's. Appending leaves the earlier conversation unchanged, which is what the Claude API's prefix check on thinking blocks requires. Anything else that must change mid-conversation travels the same way. One exception applies: if the route switches inside a tool loop, Claude Sonnet 5.5 can ignore such messages. For that case, write each model's instructions into the shared `system` prompt, labeled by model. Note also that some models, Claude Sonnet 5 for example, don't accept mid-conversation system messages.